**Ephemeral and living artifacts: the basic distinction**

Kevin Martin's article "How the Claude Code team uses Artifacts," published on claude.com on December 16, 2026, describes how the team separates short-lived artifacts from lasting ones and how it keeps the lasting ones up to date. An artifact, in Martin's definition, is anything Claude makes for you. It can be a document, a dashboard, a prototype, or a small interactive tool.

Many types of artifact exist, but the Claude Code team finds that they typically fall into two buckets. Ephemeral artifacts are useful briefly, receive no maintenance, and are disregarded as time goes on. Living artifacts deliver value over long periods, are frequently maintained or connected to live data, and are viewed or referenced often. The line is not fixed, since an artifact sometimes begins as one kind and drifts into the other.

The article opens with two artifacts from a single day in October. One was a "Project Tracker" that the team created and shared, holding its overarching goals, milestones, owners, and rules. The other was a meeting brief that the team asked Claude for while preparing the project's first phase. When the article appeared, the team had not opened the brief since the meeting, while it was still updating and consulting the tracker, which Martin calls "a living source of truth."

Before Claude builds anything, the team asks one sorting question: "How long will this artifact remain relevant?" The answer decides how much care the artifact gets. One that a team depends on needs an owner and upkeep, and the team often hands the upkeep to Claude through a routine, meaning a task that Claude runs on a schedule. One that nobody will open next week does not need that level of attention.